The `mcp` subpackage of the Anthropic Go SDK holds the client-side MCP helpers for Go. These functions convert between Model Context Protocol (MCP) types and Claude API types for programs that manage their own MCP client connection. The subpackage builds on the MCP Go SDK, and this command fetches it:

```bash
go get github.com/anthropics/anthropic-sdk-go/v2/mcp
```